`setup-pulseaudio.sh` is the script that the partner-built Zoom plugin (anthropics/knowledge-work-plugins) gives for headless operation of the Zoom Meeting SDK on Linux. It first starts the PulseAudio daemon. It then loads `module-null-sink` twice through `pactl`, once for a virtual speaker and once for a virtual microphone.

```bash
# Start PulseAudio daemon
pulseaudio --start --exit-idle-time=-1

# Create virtual speaker
pactl load-module module-null-sink sink_name=virtual_speaker sink_properties=device.description="Virtual_Speaker"

# Create virtual microphone
pactl load-module module-null-sink sink_name=virtual_mic sink_properties=device.description="Virtual_Microphone"
```